Two developers at a craft-beer distributor hit the same wall on the same morning. Each tried to save a stock-forecasting agent that names a newer Claude model, and each got `model is not supported`. One server calls AWS. The other calls the Claude API through an internal gateway.

Both run self-hosted Claude Managed Agents, where the `anthropic` and `bedrock` providers find a model newer than the server's release in the provider's model list. A list that the server can't read is one cause of this error, and the check depends on the provider:

- With `bedrock`, review the list permissions and the `inference.list_models` setting.
- With `anthropic`, see whether the gateway named in `ANTHROPIC_BASE_URL` serves the model list, because it might not.

Either developer can skip the list by adding a model entry, with `effort_default` set. A changed setting requires restarting the servers.